**Fallback models and thinking after a Claude refusal**

A fallback model is the model that takes over a request after the Claude model you asked for refuses. None of the permitted fallback models can read the refusing model's thinking blocks, which hold its reasoning from earlier turns, so the fallback answers without that reasoning. The gap is temporary under preserved thinking. When the conversation is back on the originally requested model, Claude reads the thinking of both models.